Twelve serverless functions wake at the same moment in a sports federation's staff analytics pipeline, and each one fetches Claude course records. Several of them come back with a "too many requests" status, although the team believed that it was within its Admin API allowance.

`GET /v1/organizations/academy/enrollments`, which lists Claude Academy enrollments, has a limit of its own in addition to the Admin API's rate limit. A 429 from it means that the organization sent too many requests. The response's `retry-after` header gives a number of seconds; the client should wait that long and then try again. The lasting fix is to send one request at a time, so the federation replaces its twelve parallel callers with a single worker that runs them in sequence. Errors from this endpoint follow the standard Claude API error format, so code that already parses Claude API errors can read them.